**Taking a break from a scheduled post, or ending it**

If you will be away and want a Monday digest on hold, tell Claude, "pause the Monday digest until I say I'm back." If a Friday update is no longer wanted at all, identify it by name with "stop the Friday status." Other adjustments work like the pause, in that you describe to Claude what should be different. These messages control routines, the recurring scheduled tasks of Claude Tag.